**How do I enable async tools in Claude Managed Agents? Just pass `true`?**

The documented value is an object: set `async_tools` to `{"type": "enabled"}` in the request that creates the session. In the Python SDK, with existing `agent` and `environment` resources:

```python
session = client.beta.sessions.create(
    agent=agent.id,
    environment_id=environment.id,
    async_tools={"type": "enabled"},
)
```

The field name varies by SDK language: it is `asyncTools` in Java and PHP, and `AsyncTools` in C# and Go. Async tools, part of Claude Managed Agents (beta), let the agent keep working and respond to messages while tool calls run. They also alter how your client answers tool calls, so read Anthropic's guide on async tools before switching them on.